Before requesting a model switch in Slack, you may want to know which models are actually open to you, since your organization's settings limit the choices. No special command is needed. Mention Claude in the thread with an ordinary question:

```text
@Claude what models can I use here?
```

This plain-language request is how Claude Tag, available to Team and Enterprise organizations but not to individual plans or third-party deployments, surfaces the current model list.